**One skills request, two generated files**

Consider a Claude Messages API request in which Agent Skills produce both a budget workbook and a summary deck. The `.xlsx` and the `.pptx` are created in the container where the skills execute, and the response reports two identifiers, one per file. Retrieving both takes two downloads, each using its own identifier. Those downloads go through the Files API: over HTTP with `GET /v1/files/{id}/content`, or in the Python SDK with `client.files.download(file_id)`.